The smallest set of scopes for inviting people to a Claude Enterprise organization depends on what the invite contains. A plain `user` invite with no groups needs only `write:members` on the Enterprise Admin API key. Two things raise the requirement: choosing the `managed` role, and naming at least one group in `rbac_group_ids`. Putting someone in a group can hand them the permissions of that group's roles, which explains the second case. In either one, the key for `POST /v1/organizations/invites` must hold `write:rbac_groups` as well as `write:members`.